**Managing sessions with Anthropic's beta API**

Starting a session in Anthropic's beta API takes `POST /anthropic/v1/sessions`, named Create Session, and enumerating sessions takes `GET /anthropic/v1/sessions`, named List Sessions. For a single session, three methods apply to `/anthropic/v1/sessions/{session_id}`: `GET` reads it (Get Session), `POST` changes it (Update Session), and `DELETE` removes it (Delete Session). Archiving has its own path, `POST /anthropic/v1/sessions/{session_id}/archive`, which the reference lists as Archive Session.